# Scripting the gateway test so that a failure stops your rollout

The `cma-server check-gateway` command of self-hosted Claude Managed Agents sends an MCP gateway both valid and invalid agent identity tokens (short-lived JWTs that name an agent). Its exit code makes it usable as a gate in a shell script.

## Prepare the settings file

The command reads a settings file of its own, called `check-gateway.yaml` here. Build it from the server's settings:

* Copy the `mcp` section and the `agent_identity` section.
* Copy `limits.mcp_call_timeout` if the server sets it.
* Leave everything else out.

Then edit `key_file` in the copy so that it points to the signing key on the machine that runs the command. That is typically `./agent-identity/signing-key.pem`, or `./compose/agent-identity/signing-key.pem` if the directory was moved into `compose`.

## Write the script

```bash
#!/bin/sh
if ./cma-server check-gateway -config check-gateway.yaml \
     -agent agent_011CYm1BLqPXpQRk5khsSXrs \
     -url https://mcp-gateway.example.com/tickets
then
  echo "gateway test passed"
else
  echo "gateway test failed" >&2
  exit 1
fi
```

The `-agent` value has to be the ID of an agent that the gateway allows. When root owns the key file, run the command with `sudo`.

## Read the result

| Outcome | What is printed | Exit code |
|---|---|---|
| Any run | One line for each request sent, with the gateway's answer | |
| Pass | Then a line starting with `check-gateway: PASS` | `0` |
| Fail | A line starting with `check-gateway:` that says what went wrong | `1` |

Both result lines start with `check-gateway:`, so a script that matches text must look for the full `check-gateway: PASS`. A run tests one header, `Authorization` by default, and `-agent-token-header` switches the test to `Agent-Identity-Token`.